Failures separated by successful turns should not add up to an abort, while failures back to back should. For a streaming `toolRunner` (beta) in `@anthropic-ai/sdk`, Claude's TypeScript SDK, the loops go inside `for (let attempt = 0; ; attempt++) { try {...} catch {...} }`, and every completed turn clears the count. API errors and a deliberately thrown truncated-input error (an application-defined `TruncatedToolInput` class) bypass the retry entirely. This is a cap on consecutive failures, set at `attempt >= 2`.

```typescript
// in the try block, after a turn's events
await messageStream.finalMessage();
attempt = 0;

// in the catch block
if (err instanceof Anthropic.APIError || err instanceof TruncatedToolInput || attempt >= 2) {
  throw err;
}
```